A developer wiring an IT monitoring connector appends a filter to the URL to fetch only failing security controls, and the call is rejected. The Compliance API's Security posture results endpoint, `GET /v1/compliance/organizations/{organization_id}/security_posture`, accepts no query parameters, so filtering happens in the client. Its errors share the body used across the Compliance API.

A 400 `invalid_request_error` has three causes: a query parameter, a missing or invalid `anthropic-version` header, or a parent organization without the Compliance API enabled. Fix whatever `error.message` names. A 401 `authentication_error` means the key is absent, unrecognized, or neither a Compliance Access Key nor an Admin API key. A 403 `permission_error` usually means the key holds neither `read:compliance_org_data` nor `read:org_audit`; either scope works. A well-formed request in cURL:

```bash
curl --fail-with-body -sS \
  "https://api.anthropic.com/v1/compliance/organizations/91012d09-e48b-438e-a489-1bebfd8fa6f9/security_posture" \
  -H "x-api-key: $ANTHROPIC_COMPLIANCE_ACCESS_KEY" \
  -H "anthropic-version: 2026-10-21"
```